Should anyone check whether an event is occurring more often among people on the new drug than among controls, when doing so means seeing who received what? A biostatistician supporting a sponsor's drug program raises this question. The protocol template in the clinical-trial-protocol skill, part of Anthropic's anthropics/healthcare repository, quotes the FDA Draft Guidance for Industry "Safety Assessment for IND Safety Reporting" on the point. That draft assigns the job to the safety assessment committee, a group chosen by the sponsor to review safety information across a development program for Investigational New Drug (IND) safety reporting. The committee should perform unblinded comparisons of event rates in investigational and control groups, as needed. The stated purpose is that the sponsor may meet its obligations under § 312.32(b) and (c).